**`possibly low memory — free some up and retry`**

`possibly low memory — free some up and retry` is a note that Claude Code agent view (research preview) adds to a row's status, after naming the exit, when a background session's process ends before it finishes starting. It appears only if the process exited silently, meaning it wrote no error and wasn't stopped by a signal, and the host reported low memory at that moment. Treat the note as a hypothesis, not a confirmed cause. If the process wrote an error before exiting, the row shows that error instead.